The flags list in clinical-note-extract is a bullet list that the skill tells Claude to give below its review table. It covers four kinds of item: range violations, unvalidated codes, conflicts and the long-note caveat. A range violation is a numeric value that is out of bounds, and an unvalidated code is a code-typed field for which MCP was unavailable or found no match. The skill extracts variables from clinical notes and sits in the healthcare plugin of Anthropic's anthropics/healthcare repository.